**Q: Command to run the end-to-end eval in the claude-cookbooks RAG cookbook?**

Open a terminal, go to the `evaluation` directory of Anthropic's Retrieval Augmented Generation (RAG) cookbook, and run:

```
npx promptfoo@latest eval -c promptfooconfig_end_to_end.yaml --output ../data/end_to_end_results.json
```

This evaluates the performance of the end-to-end system using the `promptfooconfig_end_to_end.yaml` config and writes the results to `../data/end_to_end_results.json`. The environment variables `ANTHROPIC_API_KEY` and `VOYAGE_API_KEY` must be defined before you start, and node.js and npm must be installed for Promptfoo to run.